**Requests**, **Tokens** and **Your spend** are the three figures that the Claude Console shows for every user profile in Claude Platform OAuth linked billing (beta), where a user profile is the record you created for a customer. They appear on the User profiles page at platform.claude.com/customers/user-profiles and cover the last 28 days. Clicking a profile opens its usage with a choice of the last 7, 28 or 90 days. For a list of one app's linked customers, that app's **Overview** tab works too.